One table can hold both money and counts, and in that case the format is chosen metric by metric. A segment analysis for 2022 to 2024 illustrates it: retail revenue reads $50.0, $55.0 and $60.0, revenue per store reads $0.5 in each year, and the number of stores reads 100, 110 and 120 with no $ sign. This approach to mixed context is Rule 5 of datapack-builder, the skill for building Excel data packs in Anthropic's Investment Banking plugin.